**Code review: order assistant built on the Python SDK thread helper**

The change moves an assistant to message threads, the beta Claude Messages API feature that keeps a conversation on the server briefly so later turns send only new messages. The product must resume chats after a worker process restarts.

```python
import anthropic

client = anthropic.Anthropic()

thread = client.beta.messages.thread(
    model="claude-opus-5-6",
    max_tokens=1024,
    cache_control={"type": "ephemeral"},
    system="You are a support agent for Acme. Keep replies short.",
)

def handle(text):
    reply = thread.send({"role": "user", "content": text})
    for block in reply.content:
        if block.type == "text":
            print(block.text)
```

**Correct as written.** `client.beta.messages.thread(...)` accepts the fields of a Messages request and makes no API request itself. Traffic starts at `thread.send(...)`, which returns a message, so looping over `reply.content` is right.

**No change needed.** One comment asked where the beta header and the expiry handling are. The helper supplies both. It builds every request, creates the thread on turn one, continues it afterward, attaches `message-threads-2026-08-12`, and replays the full conversation when the API can't continue the thread.

**Blocking.** Nothing here saves the conversation. The helper's copy exists in memory for as long as the `thread` object does, and it is written nowhere else. A restart discards it. The server is no substitute, because no create or continue response confirms that a turn was stored, and a missing turn surfaces only at the next continue request. The application remains the authority on what was said. Since these chats must outlive the process, `handle` should record each user message and each reply in the application's own storage.